**`/memories/patterns.md` as a starting point**

`/memories/patterns.md` is the example that the Claude Cookbook memory tutorial (for Claude Sonnet 4.6, dated May 22, 2025) gave for starting a project with a single memory file for patterns. The advice concerns the Claude API memory tool, `memory_20250818`, a client-side, file-based tool that was in beta. The same tutorial advised implementing per-project memory isolation to prevent cross-contamination. A memory tool call that creates the file looks like this:

```json
{"command": "create", "path": "/memories/patterns.md", "file_text": "..."}
```